Anthropic can tie usage to a particular session, agent or environment of a self-hosted Claude Managed Agents server that uses the Claude API as its inference provider. Server-generated IDs make this possible; they reveal their creation time but hold no names and no content. They travel in `anthropic-managed-agents-session-id`, `anthropic-managed-agents-agent-id` and `anthropic-managed-agents-environment-id`, which cannot be switched off. Pointing `ANTHROPIC_BASE_URL` at a gateway or proxy sends the three headers to that address.